**Is there a separate MCP elicitation model for single-process servers?**

*My server is one process, so I assumed MCP recommends `await` for me and the retry-based flow only for multi-process deployments.*

That split was considered and rejected. The authors of SEP-2322, the Model Context Protocol proposal on multi round-trip requests created 2026-02-03, looked at offering two programming models chosen by deployment type, which would have preserved `await` semantics. They decided it would add complexity to the developer experience and make switching between single-process and multi-process deployments harder. The proposal recommends one way to do elicitation (a server asking the client for input) for both. SDKs may still support the `await` style for existing tools and backwards compatibility, though they should mark it legacy/deprecated.